**Q: What do I still have to do in Okta after deploying the Claude apps gateway with the AWS Terraform example?**

Register the gateway's callback address on your Okta OIDC web app. For the module in `examples/gateway/aws/terraform` (anthropics/claude-code), the address to register is:

```
<public_url>/oauth/callback
```

Here `<public_url>` stands for the `public_url` value in `gateway.yaml`, your internal gateway hostname. At the same time, confirm that `public_url` matches the host you aliased to the internal Application Load Balancer in Route 53, using the `alb_dns_name` and `alb_zone_id` outputs. Terraform does not do the Okta registration; it is one of the steps the operator performs after the deploy.